**Q: Does restricting Claude Code to managed hooks also affect a plugin marketplace's `headersHelper` command?**

It does, on Claude Code v2.1.238 or later. When the managed setting `allowManagedHooksOnly` is `true`, Claude Code blocks marketplace `headersHelper` commands along with unmanaged hooks. Two cases escape the block:

- The marketplace is one that managed settings themselves declare.
- `disableCommandPluginSources` is explicitly set to `false`. An unset value doesn't count.

If a single marketplace needs its `headersHelper`, declaring that marketplace in managed settings covers it. Setting `disableCommandPluginSources` to `false` is the broader change, because it also allows plugins with a `command` source, which are otherwise disabled in terminal sessions under `allowManagedHooksOnly`.